Repeat usage of Claude Code, where colleagues come back after a first try, is the result to look for after holding two or three brief pairing sessions and pinning an FAQ message of frequent questions and answers. The next milestone is channel questions being handled by someone besides the original promoter, which follows finding a second champion and briefly telling a lead or administrator what works and what does not. The Claude Code champion kit places these steps in Week 3 and Week 4 of its thirty-day playbook, a sequence meant to be adapted to each team.